A school district's IT lead wants Claude to ask before reading certain sites and to refuse others. Pages now arrive through the district's own fetching server, and the lead is unsure whether the rules should name that server's tool.

They should not. In Claude Desktop on 3P, a remote `managedMcpServers` entry with `replacesBuiltinTools` makes Claude's web fetch get every page through a tool of that MCP server, and rules and hooks are still written on `WebFetch`. One requirement falls on the server's developer: beside a `domain:` deny or ask rule, the tool must return `destination_url` in its structured content.

The lead keeps the rules on `WebFetch` and asks the developer to add that field to the tool's result. `allowedEgressHosts` and the sandbox do not limit this server, which decides for itself what it reaches.